A newsletter tool built in PHP asks Claude for two things: full article drafts, where all the text should be shown, and subject lines, where only the first piece of text is wanted. The developer has been wrapping `$message->content[0]->text` in a try/catch to survive occasional crashes.

The Anthropic PHP SDK returns `$message->content` as an array of blocks of mixed types (`TextBlock`, `ToolUseBlock`, `ThinkingBlock`), so the safe pattern checks each block's `type` before touching `->text`. For drafts, the loop prints every text block:

```php
foreach ($message->content as $block) {
    if ($block->type === 'text') {
        echo $block->text;
    }
}
```

For subject lines, a `break;` after the `echo` stops at the first text block, wherever it sits in the array:

```php
foreach ($message->content as $block) {
    if ($block->type === 'text') {
        echo $block->text;
        break;
    }
}
```